**Q: If the login redirect comes back with an error instead of a code, my MCP client can just show the message, since there's no token at stake. Correct?**

A: Not before checking it. In Model Context Protocol (MCP) authorization over HTTP-based transports, the `iss` check applies to error responses as well as successful ones. `iss` is the issuer parameter that an authorization server supporting RFC 9207 returns in its redirect.

The client validates it against the `issuer` it recorded from the validated authorization server metadata before opening the browser, without normalizing either value. If the authorization server advertises support for `iss`, a response that omits it must be rejected. When the check fails on an error response, the client must not act on the error or display it.